While rotating an OAuth app secret, a contractor named Ole decides to change a second thing in the same request: he wants the secret sent in the POST body instead of through HTTP Basic authentication. Afterwards the method is the same as before.

That result is expected from Update a Credential, the Claude API beta endpoint `POST /v1/vaults/{vault_id}/credentials/{credential_id}`. For an MCP OAuth credential in a vault, a new `client_secret` goes under `auth.refresh.token_endpoint_auth`. The credential keeps its current `token_endpoint_auth` type even when the `type` sent with the secret is the other one. Ole's credential uses `client_secret_basic`, and he sent this `refresh` object:

```json
{"token_endpoint_auth": {"type": "client_secret_post", "client_secret": "rotated-secret"}}
```

The secret is replaced, and the type remains `client_secret_basic`. There is also a precondition: the credential must already use `client_secret_basic` or `client_secret_post` for its client secret to be replaced.